**Q: I've always started with `ant auth login`. Same routine now that we reach Claude through our Google Cloud project?**

No, `ant auth login` doesn't apply to Claude Models on Google Cloud (Anthropic managed). The `ant` CLI relies on your Google sign-in there, so log in with `gcloud`, set the project and workspace ID, and then check the result:

```bash
gcloud auth application-default login
export ANTHROPIC_GOOGLE_CLOUD_PROJECT="my-project"
export ANTHROPIC_GOOGLE_CLOUD_WORKSPACE_ID="wrkspc_..."
ant auth status
```

The last command should report `Google Cloud` as the active credential. If it shows something else, look for a setting that outranks the Google Cloud ones, such as `ANTHROPIC_API_KEY` or `ANTHROPIC_PROFILE`, and make sure you are on the latest `ant`, 1.43.0 or later.